**I built an MCP connector and want it listed in Anthropic's directory. I assume I need to get into a partner program first?**

No partner program application is needed first. Anyone on a paid Claude plan can submit a connector or a plugin to Anthropic's directory for review. Two conditions apply. The plan has to be a paid one, and on Team and Enterprise plans an Owner makes the submission, so a member of such an organization should hand the connector to an Owner to submit. Keep in mind that what you submit goes in for review. The same route covers plugins, the packages that bundle skills, MCP connectors, commands, and agents.